`content_block_start` begins every streamed thinking block in the Claude API, with both fields still blank:

```sse
event: content_block_start
data: {"type":"content_block_start","index":0,"content_block":{"type":"thinking","thinking":"","signature":""}}
```

`thinking_delta` events follow, then a single `signature_delta`, and `content_block_stop` ends the block. A `redacted_thinking` block, which holds encrypted data for reasoning redacted for safety, is delivered complete in its `content_block_start` event, and an estimated token count may come after it.